**Code review: a Rust chart-explainer service and its planned extensions**

Approved as written. This code calls Claude Opus 4.8 through the Rust SDK's client for Claude in Amazon Bedrock, the `bedrock-mantle` endpoint:

```rust
use anthropic::{
    platforms::bedrock_mantle,
    types::messages::{MessageCreateParams, MessageParam},
};

let client = bedrock_mantle::ClientBuilder::from_env()
    .region("us-east-1")
    .build()?;

let question = MessageParam::user("Explain what a waterfall chart shows");
let params = MessageCreateParams::new("anthropic.claude-opus-4-8", [question], 1024);
let message = client.messages().create(params).await?;
println!("{}", message.text());
```

My comments concern the four extensions proposed in the description, which were copied from our Claude API service.

1. **Pass chart images by link.** URL sources for images and documents are unsupported on `bedrock-mantle`. Uploading through the Files API is not a way around that, since it is unsupported too.
2. **Recompute chart values with code execution.** Code execution belongs to the server-side tools, and that whole group is missing here: code execution, web search, web fetch, and advisor. Programmatic tool calling is missing as well. Tool use itself works, including the Bash, Text editor, Memory, Computer use, and Browser use tools.
3. **Attach a charting Skill and an MCP server.** Neither Agent Skills nor the MCP connector is available on this endpoint.
4. **Add `fallbacks` to the request.** That parameter turns on server-side fallback, which `bedrock-mantle` does not offer. Plan for the client-side fallback pattern.

Before proposing another feature, find it through the Features overview and read the Availability section on its page. This endpoint appears there under the name "Amazon Bedrock".